**Reusing proven domains to publish a Linked billing app**

An organization can publish a Linked billing app (Claude Platform OAuth, beta) without adding a DNS record if its earlier proofs are broad enough. They must cover the homepage and all redirect URIs other than those on `localhost`, `127.0.0.1`, or `[::1]`. With that coverage, a homepage and a redirect URI may sit on two different proven domains, and the Claude Console's publishing dialog box omits the step named **Prove your domain**.